**I'm new to Claude for Manufacturing and bad at remembering commands. Do I have to call the breakdown-diagnosis skill by name when a machine fails?**

You don't. The README for Anthropic's Claude for Manufacturing plugin says there is nothing to memorize: you describe what you need and the right skill picks it up. The breakdown-diagnosis skill's description says to use it when someone says things like these:

- "the machine is down"
- "what's wrong with this machine"
- "why does this keep failing"
- "diagnose this"
- "which machines are hurting us most"

The phrases cover a machine that has just stopped, a failure that repeats, and a question about the plant's machines as a group.